A head of product has read many reports about rivals that describe the market and then stop, leaving him unsure what to change in next quarter's plan. The competitive-brief skill, part of the product-management plugin in Anthropic's anthropics/knowledge-work-plugins repository, ends its brief with a section called Strategic Implications that ties the analysis back to product strategy.

The section answers four questions. What should the team build, accelerate or deprioritize based on the analysis? Where should it differentiate, and where should it achieve parity with competitors? How should it adjust positioning or messaging? What should it monitor going forward?

Strategic Implications is the seventh and last section, coming after Opportunities and Threats. When he runs `/competitive-brief` and Claude asks what decision the brief will inform, he can answer product strategy or feature prioritization.